An admin on a Claude Team or Enterprise plan who needs to buy more seats can do so in the admin panel. The same panel is where the admin directly manages how seats are allocated and provisions users. Anthropic's August 20, 2025 announcement of controls for Claude business plans names this feature self-serve seat management.